**Revoke an unused certificate, then decide about compromise**

Revoke an unused certificate is the procedure for a certificate authority (CA) that appears under **Certificates** on a Claude Enterprise MCP tunnel's page and that nobody can account for. Work through it with an Owner. Its first check rules out an old CA that an install still serves. Removing the CA may not finish the job: when it stays unexplained after that check, you also follow the response to a compromised MCP tunnel, even if the Owner has already revoked the CA.